`limit` and `page` are pagination parameters on the Claude API's Get Activity Summaries endpoint, `GET /v1/organizations/analytics/summaries` (Claude Enterprise, `read:analytics` scope), and neither currently affects the result. `limit` accepts 1 to 1000 and defaults to 100, but it does not yet shorten the series. `page` takes an opaque cursor from a previous response's `next_page`, a field that is always null for now. The full day series, at most 366 entries, arrives in a single page.